One new hire at a renewable-energy firm shows colleagues her saved Claude instructions on screen, yet the firm's tips-sharing tool has no entry for her. At her previous employer, in spring 2026, she began moving her personal Claude account's data into that company's organization and never completed it.

The tool reads the Compliance API's user preferences endpoint (beta, Claude Enterprise organizations only). It withholds both `conversation_preferences` and `cowork_global_instructions` for a member who did any of these:

* Chose to start fresh in a domain claim, a process that asks people to move their personal account's data into an organization or start without it.
* Missed the deadline to respond to a domain claim.
* Started moving personal account data into an organization before September 1, 2026 (UTC).

Her unfinished move counts, with or without a domain claim. The claim or move can involve any organization, including one outside the firm's parent organization.